Structure & Identity is the first of the five decisions in a Claude Enterprise rollout. It answers two questions: how many organizations the company runs, and which groups live inside those organizations. Its place at the front of the order comes from its reach, since every other control in the rollout scopes to the groups defined here. Access, Governance, Spend, and Visibility are decided after it.